**Q: I assume the link script in anthropics/anthropic-cli accepts only tagged releases of the Go SDK. Is that so?**

It accepts more than tags. The `./scripts/link` script, which links the `ant` Claude Platform CLI against a different version of the Anthropic Go SDK, has two forms. To use a specific version from a repository, run:

```sh
$ ./scripts/link github.com/org/repo@version
```

In that command, the version can be a branch, a git tag or a commit hash. To use a copy of the SDK on your own machine, pass its path:

```sh
$ ./scripts/link ../path/to/anthropic-go
```

A git tag is therefore one of three kinds of repository version, and a local copy is also allowed.